**Setting the `updated_at.gte` bound for each polling run**

The `updated_at.gte` filter keeps Compliance API local session transcripts (Claude Enterprise, users' machines) current when consecutive windows overlap. Set it a few minutes before the previous run's start time. Using that exact time silently and permanently drops any session whose final call was still indexing then. Afterward, deduplicate sessions on `id`, re-fetch their transcripts, and deduplicate messages on `id`. For a previous run that started at 12:00 UTC:

```bash
curl --fail-with-body -sS -G \
  "https://api.anthropic.com/v1/compliance/apps/sessions/local" \
  -H "x-api-key: $ANTHROPIC_COMPLIANCE_ACCESS_KEY" \
  -H "anthropic-version: 2026-10-21" \
  --data-urlencode "updated_at.gte=2026-07-09T11:55:00Z"
```